**Archive** is an entry in the row menu of each tunnel on the MCP tunnels page of the Claude Console. MCP tunnels on Claude Platform, in research preview, route traffic to MCP servers in a private network. To use the action, go to `platform.claude.com/workspaces/default/resources/mcp-tunnels`, choose the workspace that holds the tunnel in the sidebar's workspace picker, open the row menu for that tunnel, and select **Archive**. The tunnel immediately stops accepting connections, and the change is permanent.